**Choose workspace: steps for a Linked billing app**

**Choose workspace** is the Claude Console button that sets the default workspace of an OAuth app in Linked billing (Claude Platform, beta). The setting appears only after an operator service account, the account that bills linked customers, has been saved.

1. Open the app's **Client authentication** tab.
2. Under the operator service account, click **Choose workspace**.
3. Select a workspace that isn't archived and that has the service account as a member.
4. Click **Save**.

Because every service account is a member of the organization's built-in **Default** workspace, that one can always be selected.